**Design Note: Treating Managed Agents Webhooks as Hints to Fetch**

An application that mirrors Claude Managed Agents resources in its own database can use webhooks, the HTTPS notifications Anthropic sends on state changes, to learn when to refresh a record. The sequence of notifications should not be the record itself, for reasons of order and completeness.

**Order.** Delivery order is not guaranteed to match occurrence order. `session.status_idled` can show up ahead of `session.outcome_evaluation_ended`, and a resource's `.deleted` event can precede its `.archived` event. A mirror that applied events as they arrived could mark a deleted vault as merely archived. State should come from the fetched resource. A `.deleted` event leaves no object to fetch and is treated as final. When the time of occurrence matters, use the payload's `created_at`; the `webhook-timestamp` header is rewritten on every attempt and times only the delivery.

**Completeness.** Webhooks are not a durable log, and events go missing in three ways:

- The final delivery attempt fails. The event is discarded silently and is not queued.
- No endpoint was subscribed to the type when the event was emitted. It is never sent, and a later subscription brings no history.
- The endpoint was auto-disabled, whether by a `3xx` response, a URL resolving to a non-public IP, or sustained failure. Each sets `disabled_reason` and can be undone in the Console, yet events from the gap are not replayed.

**Resulting design.** Subscribe to each needed type in advance, fetch on receipt, and add a reconciliation job that lists or fetches resources wherever every transition must be observed.